**Extra or split sessions from a science desktop app**

A Claude Enterprise reviewer reading Compliance API results may find one conversation recorded as two local sessions (sessions on a user's machine), a standalone session devoted to naming a conversation, or additional messages within a transcript. None of this signals a fault when the product is Claude Science, identified by the `product_surface` value `claude_science`. The split follows some app updates. Standalone sessions hold the app's background work, which covers reviewer and delegation tracks on newer versions, while older versions place part of that work in the conversation's transcript.